Once Claude Code is live, an admin still has to get developers using its individual features. Short Slack or Teams posts suit that job when each one opens with a hook, states the payoff, gives a "try it now" prompt, and ends with a docs link. Twenty paste-ready messages built on exactly that structure make up the tips and tricks campaign, which is Part 2 of the Claude Code communications kit published by Anthropic.